A retired bookkeeper on Claude Free is following a friend's instructions for clearing many chats at once on claude.ai. The friend said to click "⋮" and then "Select," but her screen shows no such option.

Deleting multiple conversations on the web version of Claude starts differently depending on the layout she sees in her recent chats:

- If "Select" isn't visible, she clicks the filter icon first.
- If her library has a Chats tab, she hovers over a chat, clicks "···" and then clicks "Select."
- If her library has tabs but no Chats tab, she hovers over a chat in Recents and selects its checkbox.

With one chat selected, she ticks the others and clicks "Delete," then "Delete" again to confirm. Before using "Select all," she should select the Chats tab or set Type to "Chats" so that artifacts aren't picked too.